**The hours ladder in `quote-build`**

`quote-build`, a skill in Claude for Manufacturing, tells Claude to flag capability before pricing and then to take machine hours per operation from a labelled ladder with four rungs:

1. current routing
2. closed-job actuals
3. the confirmed design
4. first principles

Setup time and run time stay separate at every rung. A superseded routing is shown but never priced, and a value labelled `probable_standard` never outranks rung 3, the confirmed design.